An auction house's Claude-powered lot-description writer has a tuning summary whose opening still praises version 2, while a later paragraph declares version 5 the winner. Each round simply added text at the bottom.

In an eval hill-climb (iterating on a Claude app against a fixed eval), `narrative.md` is a snapshot of the story so far, not an append-only log. After each scored round it is overwritten wholesale. The model reads all of the `vN/change.md` rationales and `vN/summary.json` results, covering every round and not just the newest. It then writes one short paragraph saying which variant is currently winning and why, in terms of the harness changes made so far. An example:

> v4 has the best recall, but v3's prompt tightening traded a little recall for precision and nets the higher overall score

The current status table stays above that paragraph.